**Q: I assumed Anthropic flips EFS on for our vendor traffic once I register our storage bucket in the Claude Console. Right?**

That's not how it works for requests through a vendor's product. With Enterprise Frontier Safeguards (EFS, in beta), your company holds its own bucket and key, but the vendor is the one that connects them and turns EFS on in its product. Leave the Claude Console alone for this traffic: don't add cloud resources there for these requests.

Your job is to confirm the program requirements and accept the terms in Anthropic's Verification Portal, and then ask the vendor how to set up the bucket and key. The vendor helps you with that. Your requests get EFS only if the vendor supports it.